Halfway through a workshop lab, Rashid, a solutions consultant, has left the default prompt untouched and is unsure whether his agent's gloomy verdict on a fast-growing customer is a bug.

It is the expected result. In the account-intelligence breakout of Anthropic's Agent SDK workshop, the dig-deeper starting `SYSTEM_PROMPT` in `config.py` typically leads the agent to rate account A-2201 "At-risk (despite strong usage)". The answer comes in four parts: health, signals, risks and a recommended play.

Under signals, it credits usage up 40% quarter over quarter, 88% seat utilization and a positive December review, then warns that executive sponsor David Oyelaran is leaving at the end of the month with no replacement named. Under risks, it cites the churn-signals playbook, which ranks sponsor departure as the #1 leading indicator because it predicts churn before usage declines.